**Can I control the model, permissions, and MCP setup of the background sessions I dispatch from `claude agents`?**

You can do it with flags. Claude Code 2.1.142 (May 14, 2026) added eight of them to `claude agents` for configuring dispatched background sessions:

- `--add-dir`
- `--settings`
- `--mcp-config`
- `--plugin-dir`
- `--permission-mode`
- `--model`
- `--effort`
- `--dangerously-skip-permissions`

For the three things you named, the relevant flags are `--model`, `--permission-mode`, and `--mcp-config`. The `claude agents` command opens agent view, the list of all your Claude Code sessions that was introduced as a Research Preview in 2.1.139 (May 11, 2026).